**We need to stop using Anthropic-managed git on our self-hosted runners. Is deleting the flag enough?**

No, that's the first of four steps for a Claude Code self-hosted environment (public beta on Team and Enterprise plans):

1. Remove `--use-anthropic-git-proxy`, the flag that turns on the Anthropic git proxy.
2. Supply the runner with its own git credentials.
3. Open the network path, so that the runner can reach every git host its sessions use on port 443 or 22.
4. Restart the runners, which makes them register without the git proxy.

When the runners are back up, start each failed session again. The usual reason for doing this is a session repository on a host other than github.com, such as GitHub Enterprise Server, which the proxy doesn't serve.